**`alwaysStartWithDefaultModel` and effort levels for other models**

`alwaysStartWithDefaultModel` set to `true` returns every new chat, task, and Code session in Claude Desktop on third-party (3P) to the default model at its starting effort level, yet one choice is still saved. In Claude Desktop 19.56994.0 or later, the app remembers the effort level that a user picks for any model other than the default, and it applies that level when the user next picks the model.